Before a clinical trial protocol is finalized and distributed, two opening parts have to come out: the Preface, and the Resources list of links to regulations and guidance. A table of contents can be generated from formatting built into the section headers. Both points apply to protocols written from the template that Anthropic's anthropics/healthcare repository includes in its clinical-trial-protocol skill.